"Where does the sensor data actually go?" asks an engineer whose greenhouse monitoring assistant reads hundreds of humidity probes. She wants Claude to report only the probes that are out of range, without every reading landing in the conversation.

Programmatic tool calling in the Claude API behaves the way she wants. Claude writes a script that runs in the code execution container. Each time the script invokes her probe-reading tool, three things happen in order:

1. The container pauses.
2. The tool call executes.
3. The result returns to the running code, not to Claude's context.

The script then handles each reading with normal control flow, for example a loop over the probes and a condition that keeps the outliers. When it finishes, only its final output returns to Claude. The short list of problem probes enters the context window, and the raw readings do not.